Which service account does a token act as after a Workload Identity Federation exchange on Claude Platform? The answer comes from the federation rule being evaluated, which has a target service account. A workload cannot pick another account by naming it in the request. It may leave the account out altogether, and if it does name one, the value has to be the rule target's tagged ID (`svac_...`). That value travels in the `service_account_id` request field, or in `ANTHROPIC_SERVICE_ACCOUNT_ID` when the Anthropic SDK is configured through the environment.